Refusal fallback on the Claude API responds to classifier refusals, which are responses with `stop_reason: "refusal"` produced when a safety classifier declines a request. It doesn't respond to every kind of decline. When the answer itself says no in ordinary text, fallback isn't triggered, so the request is not passed to another model on that basis.